Makebox Ghl is the connector bundled with the Invoices & Payments for GoHighLevel plugin, a MakeBox plugin in the Claude plugin marketplace. The listing shows it under "What's included" and says it connects to `mcp.makebox.ai`. It appears there alongside the plugin's eight skills, which cover tasks such as checking unpaid invoices, sending invoices and recording payments in GoHighLevel.